A developer at a logistics startup is writing a setup script in Python and wants its first step to print which Anthropic organization it is about to change. She has been copying the details out of a browser tab by hand.

The Admin API fits this job. It manages the organization itself (members, workspaces, API keys) and does not send messages. In the Python SDK its operations live under `client.beta.organization`, available in releases from August 26, 2026 on, and `retrieve()` returns the organization's info:

```python
org = client.beta.organization.retrieve()
```

Here `client` is the default SDK client, which reads an Admin API key (`sk-ant-admin...`) from `ANTHROPIC_API_KEY`. If a teammate ports the script, every operation keeps the same shape in each SDK language and only the accessor style changes. TypeScript uses camelCase sub-resources such as `apiKeys`, Java chains `client.beta().organization()`, and Go names the organization info call `Organization.Get(ctx)`.